An aquarium's lone developer wants Claude to draft the placards for new tanks, and the first thing she looks for on Azure is an API key. There is nothing to copy yet, because in Claude in Microsoft Foundry the key is the last item in a fixed sequence:

1. Open the Foundry portal at `https://ai.azure.com/` and create or select a Foundry resource, which holds security and billing configuration.
2. Write down the resource name. It fills `{resource}` in endpoints such as `https://{resource}.services.ai.azure.com/anthropic/v1/*`.
3. Deploy a Claude model inside the resource. A deployment is the model instance that the API calls.
4. Open that deployment's **Details** tab and copy the **Target URI** (the endpoint URL) and the **Key** (the API key).

With those two values, her placard script can start sending requests to Claude.